**Getting metrics and events out of a Claude Agent SDK agent**

Teams that want to observe an agent built with the Claude Agent SDK can turn on an export of metrics and events without changing how the agent behaves: a run proceeds the same way whether the export is active or not. The capability is inherited from the Claude Code runtime, which the SDK also runs on. The standard that this optional export uses is OpenTelemetry, often shortened to OTel.